**Why freshly labeled content can still be readable by Claude**

A file that just received a Microsoft Purview label from an auto-labeling policy or a library default can remain readable by Claude for a while, even when that label is on the organization's blocked list. Microsoft decides when a newly applied label is recorded. Content with no label, or with the wrong one, may get through as well. All three gaps have one cause: Claude checks its list against the label that Microsoft reports or that the document or attachment stores. This comparison is how sensitivity label blocking, a beta for Enterprise plans, works.